Reviewing her reps' decks, a sales manager named Adaeze notices that the same pipeline stage means one thing to one rep and something else to another. She wants everyone working from one set of definitions.

On Team and Enterprise plans, a Claude project can be shared with a team. A project holds files and instructions that each chat started in it uses. If Adaeze puts the stage definitions in a territory project and shares it, a stage means the same thing in every deck she reviews. Sharing the project doesn't share her chats in it. Teammates can open its files, though, so she leaves out any customer file they shouldn't see. If a Project coordinator switch appeared when the project was created, it needs to be off for sharing to be possible.